Before approving a step-by-step agent pipeline for processing supplier catalogs, a finance director asks two questions: can the team say in advance what it will cost, and what is being given up in return?

Anthropic's "Building Effective AI Agents" guide addresses both for sequential workflows, in which agents follow predetermined control flow. It says their key advantage is operational predictability. A team can map out the entire process flow, estimate execution costs and debug issues by examining specific workflow stages. That covers the director's first question. The second has a direct answer as well: the predictability comes at the cost of flexibility when handling edge cases or novel scenarios that don't fit the predefined workflow structure. A catalog in an unusual form that no stage anticipates is the kind of case such a pipeline handles less flexibly.